**Telling Claude where the financial data should come from**

Claude can reach financial data through multiple integrations, and they provide different types of data. To direct a request to the right place, write the provider's name into the prompt itself. For SEC filings and fundamentals, that name is Daloopa. When the analysis needs S&P Global market data or business relationships, specify Kensho/S&P Global.